**Questions and answers on changing an existing Workspace through the Claude platform API**

*Which request fetches one Workspace?*
The Workspaces API on the Claude platform returns a single Workspace in response to GET `/v1/organizations/workspaces/{workspace_id}`, where `{workspace_id}` stands for that Workspace's ID.

*Which HTTP method updates a Workspace?*
Updates use POST. The path is the same one used for retrieval, so the full request is POST `/v1/organizations/workspaces/{workspace_id}`.

*How is a Workspace archived?*
Archiving is a separate operation with an extra path segment: POST `/v1/organizations/workspaces/{workspace_id}/archive`.

*What values can `AllowedInferenceGeo` take?*
That type in the Workspaces API has exactly two listed values. One is `"global"` and the other is `"us"`.

*What does the error `baa_confirmation_required` mean?*
It comes with HTTP status 400 and applies to an organization that has a Business Associate Agreement, abbreviated BAA. Enterprise Frontier Safeguards are not covered by the BAA, which is why the request was refused.

*Did any part of that request take effect?*
No. When `baa_confirmation_required` is returned, the request changed nothing.

*Where is that change made instead?*
It is made in the Claude Console, where the person making it confirms that no protected health information (PHI) will be sent to the Workspace.